**Building an agent with six Claude tool features in Java**

*We plan on MCP, memory, tool search, web search, strict tool use and programmatic tool calling. That all sounds cutting-edge, so does the whole agent run on the beta client?*

Only one of those six is beta. In the Anthropic Java SDK, a feature's status decides the client path: beta features are called through `client.beta().messages()`, and non-beta features through `client.messages()`.

The MCP connector is the beta one. The memory tool, tool search, web search, strict tool use and programmatic tool calling are all non-beta.

Your imports follow the path. `client.messages()` uses types from `com.anthropic.models.messages`, while `client.beta().messages()` uses `com.anthropic.models.beta.messages`. Both packages define `MessageCreateParams`, so import the one that matches the path you call.